**Which plans include sensitivity label blocking in the Claude Office add-ins?**

*I assumed every Claude plan could block Purview labels in Word and Excel. Is that right?*

No. Sensitivity label blocking, the setting that stops Claude for Excel, PowerPoint, Word, and Outlook from reading documents and email with Microsoft Purview sensitivity labels your organization has chosen, is available on Enterprise plans. Sign-in matters too: the feature applies when a member signs in to the add-in with an account that belongs to the Claude organization. Organizations that connect through Amazon Bedrock, Google Cloud Vertex AI, Microsoft Foundry, an API key, or a gateway use `access_policies` instead, and those managing the add-ins from the Enterprise Admin Console use its Office Agents page.